**Hi all, first week with Claude Managed Agents. My chat UI prints whatever is in `agent.thinking` and `agent.message`, but the thinking events give me nothing to print. Am I parsing them wrong?**

Your parser is probably fine. `agent.thinking` is only a progress signal: it tells you that the agent is thinking, and it does not carry the thinking content. There is no reasoning text in that event to extract.

The words meant for your user arrive in `agent.message`, which holds the agent's text output. A sensible split is to let `agent.thinking` drive a spinner or a "thinking…" label and to render only `agent.message` as chat bubbles. By default, each `agent.message` is buffered and emitted after the model request that produced it finishes.